**`Input is too long for requested model.` on Amazon Bedrock**

`Input is too long for requested model.` is Amazon Bedrock's wording for a request that exceeds the model's context window. Claude Code handles it the same way as its `Prompt is too long` error. That was not the case before v2.1.217: Claude Code didn't recognize the Bedrock text, so auto-compact, the automatic compaction of the conversation, never triggered on it, and running `/compact` failed with the same error.